A property-management firm's agent issues deposit refunds to departing tenants. Its developer never built an approval screen, because Claude Fable 5.2 tended to pause and ask before sending money. Now he is adding Anthropic's "Finishing work" text to the system prompt so that the agent stops abandoning long batches. That text tells the model to persist while it owes work and to proceed where it might have offered to wait.

He should build the approval screen too. With a persistence prompt like this one, Claude Fable 5.2 asks less often, so the pause he relied on becomes less frequent. The prompt does say "This does not override the need for confirmation on risky or destructive actions," yet Anthropic still advises developers to keep their own confirmation step for risky or irreversible actions. For him, that means the application holds each refund until a person confirms it.